**Questions and answers on the design goals of Rocket Money's Rowan**

*Rocket Money already had an app with millions of users. Why add an agent?*
The app's value depended on people doing the work themselves, and many who want to manage money well do not have the time, aptitude, or interest to sit in an app. Rowan, the company's Claude-based financial agent, is meant to deliver that value without asking for attention. Aaron Dignan, VP of Product & AI, framed the goal as putting a financial expert in everyone's pocket, and Chase Adams, VP of AI Engineering, said that he did not want to make anyone open a dashboard or read a graph.

*How accurate did the team think Rowan had to be?*
Dignan put the standard this way: "We're in finance. Our bar for accuracy needs to be 100%." The need for an agent that moves real money to be right every time shaped how the team built it.

*Does a model grade its own work in Rowan's evals?*
No. The architecture is built to be auditable, and structured outputs allow the team to run evals against deterministic results rather than having a model judge itself.

*What happens when a user asks about something unrelated to money?*
Classifier fall-throughs catch off-topic requests early, which keeps conversations from drifting away from money.

*What part did Agent Skills play?*
Rowan runs routine tasks as code that an agent repairs when it breaks. That self-healing pattern crystallized when the team saw Agent Skills, which allowed them to bundle executable scripts with instructions, not just prose.